Four terminal tabs are open on Tomasz's workstation, each running Claude Code on a different part of a mobile game. A notice says that a message from one session to another was dropped, but it names the recipient only as `uds:/tmp/cc-socks/13605.sock`. He starts guessing which tab that could be.

Guessing isn't needed. Claude Code's `/status` command shows a `Peer address` row in each session, and that row holds the address that cross-session messages, the messages Claude sends between your sessions, use for that session. Tomasz runs `/status` in each tab in turn and compares the `Peer address` value with the address from the notice. The tab whose row matches is the session that discarded the message. The same row shows the session's socket path, which is where to look when a send to that session is refused repeatedly with `reply target is a symlink`.